A video editor at a small agency, Dele, is unhappy that a creator-style clip looks too polished, and he asks at which step of the pipeline the problem should be fixed: when the still is prepared, or when it is animated.

The QuickDesign skill puts the fix at the still. Its edit-not-regenerate rule tells Claude to have `nano-banana-2` modify the creator's uploaded photo instead of composing a new frame, and the rule applies at that image stage, not at the Seedance video stage. The skill's explanation is that "by the time Seedance runs, the aesthetic is already locked." The edited image serves as the `@Image1` reference for the first segment of Seedance R2V (reference-to-video), which takes its first frame from it.

In practice, Dele's attention belongs on the `nano-banana-2` prompt, which by default should open with `Edit @Image1: ...` rather than `Compose ...`.